# Worked example: a CentOS 9 build host for the Zoom Meeting SDK

A developer has a CentOS 9 server and wants to compile a Zoom Meeting SDK app that also processes video. She follows the Meeting SDK Linux reference in the partner-built Zoom plugin (GitHub repository anthropics/knowledge-work-plugins), whose CentOS instructions cover versions 8 and 9.

She starts with the compiler toolchain, which the reference calls the build essentials:

```bash
sudo yum install cmake gcc gcc-c++
```

Because her server runs CentOS 9, she then enables the required repositories, a step that the reference marks for that version:

```bash
sudo dnf config-manager --set-enabled crb
sudo dnf install epel-release epel-next-release
```

Next come four XCB packages and three OpenGL/Mesa packages. The reference lists the Mesa group for runtime.

```bash
sudo yum install libxcb-devel xcb-util-devel xcb-util-image xcb-util-keysyms
sudo yum install mesa-libGL mesa-libGL-devel mesa-dri-drivers
```

FFmpeg is optional in the reference and serves video processing. Her app handles video, so she runs the command that the reference gives for it:

```bash
sudo yum install -y libavformat-dev libavfilter-dev libavdevice-dev ffmpeg
```

Later she sees an error that mentions SDL2. The reference has a conditional step for that case, and on CentOS 8/9 it is a single package:

```bash
sudo yum install -y SDL2-devel
```

A colleague on Ubuntu 22/23 who met SDL2 errors would install three packages instead: libegl-mesa0, libsdl2-dev and g++-multilib.